# How to attach Agent Skills to a Claude API request

Agent Skills package instructions and resources that Claude uses automatically when they are relevant. These steps cover the Messages API of the Claude API.

1. **Include the code execution tool.** Skills execute inside this tool's container, so the API requires it whenever you use a Skill.

2. **Decide between a pre-built and a custom Skill.** Anthropic's pre-built Agent Skills cover four document formats, each with its own `skill_id`:

   | Format | `skill_id` |
   | --- | --- |
   | PowerPoint | `pptx` |
   | Excel | `xlsx` |
   | Word | `docx` |
   | PDF | `pdf` |

3. **Upload a custom Skill if you need one.** For a workflow of your own, create the Skill and upload it through the Skills API, which is the set of `/v1/skills` endpoints. Pre-built Skills skip this step, since you reference them by ID.

4. **List the Skills in `container.skills`.** Every entry gives the Skill's `type` and its `skill_id`. The mechanism is identical for pre-built and custom Skills, so you have one pattern to learn.

5. **Check what the Skill's scripts expect.** The container on the API is a sandbox. It has no network access, and packages cannot be installed at runtime. A Skill whose instructions begin by downloading a file or installing a library will not be able to carry out that step there.